The **Code** tab in Claude Code Desktop is where you start testing an iOS app with the iOS Simulator pane, a public beta feature on macOS that shows the running app beside the conversation. Start a session there with your app's project as the project folder. Any project that builds an app for the iOS Simulator works. Then phrase the task around running or verifying the app:

```text
Build the app and run it in the simulator to check the onboarding flow.
```